Which background results will a message thread reject? A developer of a crop planning assistant wants to know before adding slow soil analyses as async tools on the Claude Messages API. A running result reports a call as still in progress, and a late result follows the call's first result. Expect a 404 error with the code `thread_not_found` for these:

- A running or late result for a tool that a `tool_addition` block defined (mid-conversation tool changes, in beta)
- A late result on a thread that starts at a `compaction` block
- A running or late result after a response with an unfinished server tool call, MCP connector call, or run of Claude's code
- A late result after a response that ended the turn on a thread whose `tools` has a server tool

To recover, replay the conversation from your own copy in a new create request that includes the result.